**Q: Same model, same parameters on every call, and my Claude conversation still loses cache hits. What in the content could be doing it?**

Check three things.

1. **Dynamic content above a breakpoint.** A breakpoint (a `cache_control` marker) caches the prefix leading up to it, so anything in that prefix that varies between requests spoils the match.
2. **Context editing.** Every context-editing pass breaks the cache, not merely the first one.
3. **Dropped thinking blocks.** When the API drops a thinking block, the messages cache changes from that block onward, even though your own code altered nothing at that spot.

The first is usually a placement error on your side. The second and third are side effects to count into the cost of whatever triggers them.